**Q: I've always rewritten old messages and tweaked the system prompt mid-session. I accept the cache miss. Is that still all it costs on the Claude API?**

Not on Claude models that run the preserved-thinking check. There, each thinking block is tied to the conversation that produced it. Editing `system`, `tools` or earlier messages invalidates that earlier reasoning in addition to restarting the prompt cache, and where the check is enforced the request is rejected by default.

The same edits cause both problems, so one discipline protects both: keep `system` and `tools` fixed for the session and treat `messages` as append-only. Which models are checked changes with releases; the current list is at `https://platform.claude.com/docs/en/build-with-claude/preserved-thinking/prefix-checks.md`.